A `thinking_mismatch_allowed` entry shows up in the Claude Messages API's `input_transformations` array (beta header `thinking-binding-controls-2026-08-01`) on a request that received no error despite a failed preserved-thinking prefix check. Claude Fable 5.1 with `prefix_mismatch_behavior` left unset is one such case. Requests that set the field never receive this type. Its `reason` has a single possible value, `prefix_binding_mismatch`, and every thinking block located after the edited point gets an entry of its own.

```json
{"type": "thinking_mismatch_allowed", "path": "messages.7.content.0", "reason": "prefix_binding_mismatch"}
```